A genealogy site turns census entries into short family stories, and its developer wants one terminal line to try Claude through Amazon Bedrock. With the latest version of Anthropic's `ant` CLI, a call to Claude Opus 5.6 is:

```bash
ANTHROPIC_BEDROCK_REGION=us-west-2 ant messages create \
  --model global.anthropic.claude-opus-5-6 \
  --max-tokens 1024 \
  --message '{role: user, content: "Hello, world"}'
```

Claude Opus 5.6 is a Covered Model, meaning it carries a data retention requirement that must be met before the first call.

Swapping in an older model takes more than a new `--model` value. The CLI sends API version `2026-10-21` by default, and Claude models numbered 4.6 or lower, such as Claude Opus 4.6 and Claude Haiku 4.5, don't support that version on Bedrock. For those models, the developer passes a request body on stdin and sets `anthropic_version` to `bedrock-2023-05-31` inside it.